**Missing install lines and broken settings files in Claude Code plugin commands**

A settings file that fails to load now draws a warning from the commands that write to it, a change that Claude Code 2.1.295 made on October 8, 2026 for `claude plugin install`, `enable`, `disable` and `marketplace add`. That version also helped plugin authors whose README lacks an install line by printing one ready to paste. The suggestion leaves the exit code untouched, `--strict` included, and it comes from `claude plugin validate`.